Finding the final forecast for one SKU, the actual sales for a region, or the uncertainty interval around a brand's forecast is a lookup in TrueGradient data. The same kind of request can name a product, variant, category, channel, customer or time period instead. In the TrueGradient Planning Analysis plugin for Claude, such requests are the job of the `truegradient-forecast-lookup` skill.